**Q: I assumed the agents on Dust are mostly meant to be built by a company's engineering team. Is that how Dust sees it?**

No. Dust's premise is that the most useful AI agents come from the people closest to the work, such as a RevOps lead automating deal prep, a chief of staff rebuilding onboarding, or a support manager turning ticket routing into a system. Dust calls these people "AI operators." Co-founder and CTO Stanislas Polu said in Anthropic's case study that "They're not always engineers," describing them as people who understand the work deeply enough to automate it. He tied this to reliability: "You can't save time with AI you don't trust." Dust's goal, he said, was agents accurate and capable enough that enterprise teams trust them with real work, not just with answering questions.